**We run our Managed Agents tool execution in our own infrastructure, and another team uses open networking in the cloud. Does either setup restrict which sites web search and web fetch can reach?**

Neither environment type limits them. In Claude Managed Agents, environments with `unrestricted` networking and self-hosted environments (created with `config: {type: "self_hosted"}`) place no limit on `web_search` and `web_fetch`. Those tools run on Anthropic's servers, and the environment's `allowed_hosts` list constrains them only under `limited` networking.

To control the tools in your two setups, work at the tool level. Each tool's `configs` entry in the agent toolset takes `enabled: false` to turn it off, plus `allowed_domains` or `blocked_domains` to control which sites it uses.